**Coming from Python, I expected `setMessagesParams()` in the Claude TypeScript tool runner to be a harmless settings tweak. Why did a turn vanish?**

TypeScript behaves differently. In the TypeScript SDK's beta tool runner, `runner.params` exposes the current request parameters and `setMessagesParams()` replaces them. Calling either `setMessagesParams()` or `pushMessages()` inside the loop tells the runner you're handling state. It drops the assistant message and tool result from that iteration and sends the next request with your state.

Python's `set_messages_params()`, used to change something like `max_tokens`, keeps the automatic append. In TypeScript, add the assistant message and tool result yourself whenever you want that turn preserved.